A freelance developer named Tomás is writing a search tool for a library's catalogue, served over MCP (the Model Context Protocol). He has added a switch between two output formats but is unsure what each one should actually contain.

The mcp-builder skill's SDK v2 guide, in the anthropics/skills repository, describes both. Markdown output is readable text for the model: headers and lists, dates written so a person can read them, display names followed by their IDs in parentheses, and no verbose metadata. JSON output serves programs instead, so it carries the complete data and keeps field names consistent.

For Tomás, the Markdown view lists each book under its title with the ID in parentheses and leaves out internal bookkeeping fields. The JSON view returns everything, with the same field names every time. The caller selects between them through the `response_format` argument, with Markdown as the default.